**How to get a first draft from `/brief-section-drafter`**

The Litigation Counsel plugin (`litigation-legal`) in Anthropic's claude-for-legal GitHub repository includes a skill called brief-section-drafter. It drafts one section of a brief in house style and in line with the case theory, aiming for every fact cited, every case checked and every argument tied back to that theory.

1. **Invoke the skill.** Run the command with the section you want as its argument, for example 'statement of facts' or 'argument II':

   ```
   /brief-section-drafter statement of facts
   ```

   Plain requests also trigger it, such as "draft the [section]", "write the statement of facts" or "argument section on [issue]".

2. **Let it load the context.** The skill tells Claude to read the case theory and house style from this file:

   ```
   ~/.claude/plugins/config/claude-for-legal/litigation-legal/CLAUDE.md
   ```

3. **Answer the opening question.** Before any drafting, the skill has Claude ask, "Is this for a written submission or oral argument?" It treats the two as different crafts. A written submission is meant to be thorough: it covers the points, develops the authority and anticipates the responses.

4. **Read the flags.** The skill directs Claude to write in the house format, tone and citation style, stay consistent with the theory, and return a draft section that marks each place where a fact or a cite needs verification.

5. **Send it for editing.** The output is a first draft only, and a partner edits it. The skill's standard for a good brief section has four parts: it is consistent with the theory, cited to the record, written in house style, and checkable.